Content that Claude Tag (Claude's presence in Slack channels) publishes as a page lives on claude.ai, in Anthropic's keeping. Removing the channel's scope deletes it, and so can the organization's retention rules for shared artifacts; until then Anthropic continues to hold whatever was placed on the page. These hosted pages are called published artifacts, and they belong in any review of what Claude Tag accumulates.